**Evidence a verifier is asked to cite**

A bare yes or no is not what Anthropic's orchestration mode example (Claude API, Python SDK, `claude-opus-5-6`) requests from a verifier subagent. The verdict should be a `report_findings` call whose summary reads `refuted: <why>` or `confirmed: <why>` and points to the deciding file:line or command output. To get there, the verifier is told to attempt to REFUTE the result, rebuild its claims with bash instead of accepting them, and search for contradictions. Doubt is to be resolved as refuted. Because bash is unsandboxed here, those checks touch the local machine directly. The function assembling these instructions is `verify_prompt_for(subtask, result)`.